**Our ticket tagger uses a tiny `max_tokens` plus a "don't deliberate" instruction, and it's been solid on Claude Fable 5.1. I assume the same combo carries over to Claude Fable 5.2?**

Don't count on it. The combination fits on Claude Fable 5.1 because that model usually follows a prompt line asking it not to think, which leaves the small token limit free for the tag. Such a line doesn't keep Claude Fable 5.2 from thinking at `medium` effort and above.

Thinking tokens count toward `max_tokens`, so the same request on `claude-fable-5-2` can run out before it writes any text and stop with `stop_reason: "max_tokens"`. Remove the instruction, then either raise `max_tokens` to make room for thinking or pick a lower effort level.